The stop reason `schema_enforcement_failed` tells a Claude API client that the generated output never matched the schema the developer supplied. Two obligations follow. The application discards the output, and it executes no tools from that response. In Python the check on `stop_reason`, the field that says why generation ended, comes before any use of the content:

```python
if response.stop_reason == "schema_enforcement_failed":
    result = None  # discard the output; run no tools
```

This differs from `tool_use`, the stop reason that does ask the application to execute a tool and continue.